Tuning a Claude request between turns of a cached conversation carries two levels of risk for the stored messages. One adjustment is certain to invalidate them, because its values are written into the prompt itself. The other may invalidate them. Whether the cached tools and system prompt go too depends, in either case, on which model serves the request. The certain case is the thinking configuration (the mode, and `budget_tokens` when the mode is extended), and the possible case is `output_config.effort`.